**Q: The Claude lineup has two names at the 5.2 level, Fable and Mythos. What do I gain or lose by picking one over the other?**

In specifications and cost, nothing changes. Claude Mythos 5.2 and Claude Fable 5.2 are one model offered under two names, so they share their specifications and their pricing: a 1M-token context window, 128K tokens of maximum output, and $8 / $40 per million input / output tokens.

What sets Claude Mythos 5.2 apart is who may use it. Anthropic makes it available only to organizations that have been verified through one of its verification programs, and the Cyber Verification Program is one example of such a program. An organization without that verification cannot use Claude Mythos 5.2.